A client can start a Claude Managed Agents (beta) listing with small pages for a quick first result, then ask for bigger ones, without discarding its cursor. It can also alter a filter between one request and the next and continue from the same cursor, the opaque value copied from a previous response into `page`. The page size is controlled by `limit`, the maximum items per page, and neither it nor the filters are locked. Sort direction is the single locked setting: changing `order` from `asc` to `desc`, or the reverse, while reusing a cursor gets a 400 response.